The owner of a bike repair shop has chosen the opening shot for each part of his video ad. He needs the same presenter in the same workshop throughout, and he doesn't know what else each prompt should contain or in what order.

The QuickDesign skill, in the anthropics/claude-plugins-community repository, sets out a structure for multi-segment Seedance R2V (reference-to-video) prompts. After the first-frame framing, each segment continues with:

1. the identity anchor, `@Image1`
2. the scene or setting, with the "in the same exact setting" pin if location continuity matters
3. an action line, which describes what the subject does
4. quoted speech
5. lighting/format

The workshop must match across his segments, so he includes the pin. No camera-motion verbs appear, whether the segments share the default framing or follow an explicitly requested cinematic progression, because the skill says that Seedance ignores or randomizes them.